**When a session's child process doesn't initialize**

A child process that fails to initialize doesn't occupy a slot indefinitely on a Claude Code self-hosted runner (public beta for Team and Enterprise plans): by default the runner waits 15 minutes and then releases the session's slot. A resumed session that loads with nothing to run can be released sooner on v2.1.337 or later, when the `--release-idle-session-min` limit arrives first and the runner applies it. The startup wait itself is adjusted with `--startup-timeout-min <n>`, where `0` switches it off, or in milliseconds with the variable:

```
SELF_HOSTED_RUNNER_STARTUP_TIMEOUT_MS=900000
```